The agent iframe is how the zoom-cobrowse-sdk skill, part of the partner-built Zoom plugin in the GitHub repository anthropics/knowledge-work-plugins, builds the agent side of a Zoom Cobrowse SDK integration. The agent page POSTs `role: 2`, a `userId` and a `userName` to the developer's own token service, which returns a JWT as `token`. The page then points the iframe at the Zoom agent portal with that token.

```javascript
const response = await fetch("https://YOUR_TOKEN_SERVICE_BASE_URL", {
  method: "POST",
  headers: { "Content-Type": "application/json" },
  body: JSON.stringify({
    role: 2,
    userId: "agent_" + Date.now(),
    userName: "Support Agent"
  })
});
const { token } = await response.json();

const iframe = document.getElementById("agent-iframe");
iframe.src = `https://us01-zcb.zoom.us/sdkapi/zcb/frame-templates/desk?access_token=${token}`;
```